A developer training site wants Claude to write a 20,000-word guide to SQL indexes. The engineer expects the answer to outgrow one request and wants the opening call set up so that the rest can be collected later.

Resumable Messages (beta) on the Claude API fits, because a long response can pause and return a resumption token for a later request. The first request enables the feature with the `resumption-2026-10-08` beta header and `"resumption": {"type": "enabled"}`. It includes no token, since nothing has paused yet. With the Python SDK and `claude-opus-5-6`:

```python
import anthropic

client = anthropic.Anthropic()
messages = [{"role": "user", "content": "Write a 20,000-word guide to SQL indexes."}]

with client.beta.messages.stream(
    model="claude-opus-5-6",
    max_tokens=32768,
    messages=messages,
    resumption={"type": "enabled"},
    betas=["resumption-2026-10-08"],
) as stream:
    response = stream.get_final_message()

print(response.stop_details)
```

If the turn paused, `stop_details` shows the token.